A local reporter is pulling bus timetables out of a transit agency's PDF, and the intricate grid keeps coming out scrambled. For tables with complex layouts, the pdf skill's REFERENCE.md in Anthropic's anthropics/skills repository passes custom settings to `page.extract_tables(table_settings)` in pdfplumber, a Python library.

The settings dictionary has four entries: `"vertical_strategy"` and `"horizontal_strategy"` are both `"lines"`, `"snap_tolerance"` is 3 and `"intersection_tolerance"` is 15. For visual debugging of the table extraction, the example renders the page with `page.to_image(resolution=150)` and saves the picture, which the reporter can open to inspect the layout.

```python
import pdfplumber

with pdfplumber.open("complex_table.pdf") as pdf:
    page = pdf.pages[0]

    table_settings = {
        "vertical_strategy": "lines",
        "horizontal_strategy": "lines",
        "snap_tolerance": 3,
        "intersection_tolerance": 15
    }
    tables = page.extract_tables(table_settings)

    img = page.to_image(resolution=150)
    img.save("debug_layout.png")
```